When speed matters most and a computer use task is short and predictable, with a consistent interface and a workflow known in advance, the advice depended on the model. Teams using Claude 4.6 models were told to run with thinking disabled. Teams considering Claude Opus 4.7 were pointed toward trying Claude Sonnet 4.6 in its place. Both suggestions for low-latency, well-defined workflows appeared in Anthropic's article "Best practices for computer and browser use with Claude," dated May 13, 2026.